Ibrahim runs the same TypeScript agent in a desktop app and in a scheduled job. In the job nobody is present to answer, so he has been patching his approval function to return early whenever it detects a scheduled run.

The TypeScript Claude Agent SDK has an option for this:

```typescript
permissionPrompts: 'none'
```

With it set, the `canUseTool` callback, his approval function, isn't called at the final step of permission evaluation. A call that reaches that step unresolved isn't simply approved. A `PermissionRequest` hook still gets a chance to decide, and if it doesn't, Claude Code denies the call.

Ibrahim sets the option for the scheduled job and puts any automated decisions he still wants into a `PermissionRequest` hook. The option requires Claude Code v2.1.259 or later.